# Worked example: who files the Connectors Directory submission?

Two builders have each finished an MCP (Model Context Protocol) server and want it listed in the Claude Connectors Directory, the catalog of verified and community connectors used across Claude products.

**Priya** pays for a Claude plan that is neither Team nor Enterprise. Anyone on a paid Claude plan can submit, so she is able to file the submission herself, subject to the role and organization requirements that apply to submitters.

**Marco** is an engineer and an ordinary member of his company's Claude Team plan. His plan is paid, but on Team and Enterprise plans it is an Owner who submits. Marco prepares the server and asks an Owner of his organization to file it. An Enterprise plan would lead to the same answer.

From there both servers take an identical route. The first task is to review the submission guidelines. The second is to ensure that the server meets the security and compatibility standards. The last is the submission itself, made through the developer portal:

```
claude.ai/directory/manage
```

Priya opens that address herself, and at Marco's company the Owner does. Each submission puts the server forward for review and inclusion in the directory.

The page at claude.ai/customize/connectors serves a different purpose: it is where a person browses the directory for their own account, while submissions go through the developer portal.